**The `auto` protocol era in the MCP Inspector**

`auto` is one of three values of the MCP Inspector's per-server `protocolEra` setting, alongside `legacy` (the default) and `modern`. With `auto`, the Inspector begins a connection by probing `server/discover`. On any outcome that is not modern, where modern means MCP as of the 2026-07-28 revision, it falls back to `initialize`. The probe has costs: it stalls against silent legacy stdio servers and it pollutes the recorded transcript.